To catch a revoked key early, the developer of a dental lab's case-tracking agent wrote a scheduled job that sends a tiny prompt every few minutes. She wonders whether the agent's server does something similar already.

A self-hosted Claude Managed Agents server does test its own credential, provided that the Claude API is the inference provider, the service answering its model calls. It checks with the Claude API that its credential for model calls is valid, once at startup and then every 60 seconds. Changing `health.check_interval` changes that spacing.

Unlike her job, these checks run no inference. They also carry none of the three ID headers found on model calls: `anthropic-managed-agents-session-id`, `anthropic-managed-agents-agent-id`, and `anthropic-managed-agents-environment-id`.